Skipping the beta header is allowed when uploading a plugin marketplace `.zip` for validation, provided the request carries an `anthropic-version` header, such as `anthropic-version: 2026-10-21`. The beta header in question is `anthropic-beta: ce-plugins-2026-09-01`, and including it is also accepted. This rule applies to Validate Plugin Marketplace Archive (`POST /v1/organizations/plugin_marketplaces/validate_archive`) in the Plugins API, available only to Claude Enterprise organizations and not to those with HIPAA readiness enabled.